Someone who has been answering permission prompts in Claude Code may want to know how many of them auto mode could have taken care of. Claude Code can estimate that number across your recent sessions, provided auto mode is available to the session and those sessions mostly ran without it. The estimate can appear in the HTML report written by the `/insights` command.